A salesperson clicks a customer's phone number in the company directory and nothing happens. No call starts and no error appears. Hana, on the help desk, gets the ticket.

This kind of link is what the Zoom plugin's Zoom Phone preflight runbook calls URI launch, and its decision tree covers the silent failure. A URI click that does nothing points to an unsupported platform or client state, or to a wrong scheme. The scheme is the opening part of a URI that identifies its type.

The runbook's integration surface step gives the matching checks for URI launch: the endpoint uses a supported scheme and the client is signed in. Hana confirms that the salesperson's client is signed in and that the platform is supported. If both hold, she asks the directory's developer to check the scheme in the link.